One million input tokens plus one million output tokens cost $15 in a batch on five Opus models, made up of $2.50 for the input and $12.50 for the output. Those models are Claude Opus 4.5, 4.6, 4.7, 4.8 and 5. The same volume costs $12, split as $2 input and $10 output, on Claude Opus 5.5 or Claude Opus 5.6. All of these figures are rates of the Claude API's Message Batches API.